**Q: I write DataHub connectors. Which commands in the DataHub Skills plugin are aimed at that work?**

Three slash commands in the DataHub Skills plugin, available in the Claude marketplace, relate to connector development. `/connector-planning` plans a new DataHub connector: it researches the source system, maps entities, designs the architecture and creates a planning document. `/connector-review` reviews DataHub connector code for standards compliance and quality. `/load-standards` reads the golden connector standard files and confirms that all of them have been loaded. The golden standards are what the plugin's `datahub-connector-pr-review` skill reviews connector implementations against, and there are 22 of them.